The settings file of a self-hosted Claude Managed Agents server takes its email configuration in two sections, `mail` and `console`:

```yaml
mail:
  host: smtp.example.com
  from: cma-server@example.com
  recipients:
    - alerts@example.com
  username: mailer
console:
  url: https://cma.example.com
```

The `mail` keys name the SMTP host, the sender, the recipients and the sign-in name. The `url` under `console` is the address that the emails link to. When the file has a `console` section already, put `url` inside it, because the server doesn't start with two of them.